**Are uploaded skills and plugins scanned?**

A Claude organization can have skills and plugins checked for security concerns at upload time. The scan is not applied to every upload, because a member whose custom role leaves out scanning has their own uploads go unscanned. The organization's state is visible in the Compliance API: call Get effective organization settings and read the true/false setting `claude_ai_skill_plugins_scanning_enabled`. A true value therefore needs to be read together with the custom roles that members hold.